Anthropic's External Researcher Access Program, which provides free API credits for high-priority AI safety and alignment research, was substantially revised in July 2024. Two groups are welcome to reapply: researchers who contacted Anthropic before that time, and researchers for whom significant time has passed since the initial application. They submit a new application, with any updated information about their research, through the new application form at https://forms.gle/pZYC8f6qYqSKvRWn9.